**Q: We're moving from Claude Fable 5 to Claude Fable 5.1. Our code forces `get_weather` through `tool_choice`. What replaces that?**

Claude Fable 5.1 returns a 400 for `tool_choice` types `any` and `tool`, as do the other models that reject forced tool use, including Claude Opus 5.6 and Claude Sonnet 5.6. Set `tool_choice` in your Claude API request to:

```json
{"type": "auto"}
```

Then move the requirement into the prompt, for example: "Use the get_weather tool to answer".

One more code change is needed. Under `auto`, Claude Fable 5.1 decides whether to use a tool, so a call isn't guaranteed. After each response, check that a tool call was made, and retry the request if it wasn't.